Two indexes feed a bicycle repair shop's lookup tool. One returns long paragraphs from service guides, and the other returns short torque-table rows. This is retrieval-augmented generation (RAG): a search finds relevant passages, called chunks, and sends them to Claude. Mechanics want to see which retrieved text backs each answer.

With the citations feature of the Claude API, the document type decides how finely Claude can point into a RAG chunk:

- To let Claude cite specific sentences inside a chunk, put each chunk into its own plain text document. The API splits it into sentences. This fits the long paragraphs.
- To prevent any further chunking, or to customize it, put the chunks into one or more custom content documents, whose content blocks are used unchanged. This fits the table rows.

Either way, set `citations.enabled=true` on every document in the request.